Caching a long conversation once for the first Claude model and again for a second model would mean paying for the same cache twice. That situation comes up when a model refuses a request and the application retries elsewhere. Claude Platform avoids the second charge when the retry includes the credit token from the refusal: billing then uses cache read prices, which vary by model. This beta mechanism is called fallback credit, and requests enable it with the `fallback-credit-2026-07-01` header.